On `DELETE` requests, and on methods that take no query or body parameters, the Anthropic TypeScript SDK (`@anthropic-ai/sdk`) throws away extra parameters without an error. Retrieving a message batch is one such call. The fix is to move the value into the final argument, under the `query` or `body` request option, remembering that each one overwrites what the method would send there. Additional headers go in the `headers` option.

```typescript
// id is the ID of a message batch; baz is an undocumented parameter
const batch = await client.messages.batches.retrieve(id, {}, { query: { baz: "value" } });
```